Anyone writing a handler for Claude API output that arrives as events has to know which event types exist. Those event types belong to the streaming feature on Claude Platform. To look them up, or to find SDK examples and best practices for working with a stream, open the streaming page at `https://platform.claude.com/docs/en/build-with-claude/streaming.md`.